A request to replace an organization's IP allowlist in the Claude API can arrive while other changes to that organization are in progress. In that case nothing is saved, and the caller should send the same request again. The beta endpoint POST `/v1/organizations/ip_allowlist` (Replace IP Allowlist) reports this situation as HTTP status 409 with `error_code: "ip_allowlist_busy"`.